# How to print the CA fingerprint on Helm or Docker Compose

These steps apply to an MCP tunnel in Claude Enterprise on release 3.0.0 or later. They print the SHA-256 fingerprint of the certificate authority (CA) that an install uses.

**Step 1: Confirm the release.** If the install runs a release before 3.0.0, stop here. Ask your Anthropic account team for the fingerprint, and leave every certificate unrevoked until you have it.

**Step 2: Check who supplied the server certificate.** An install that uses your own server certificate skips the commands in step 3, whatever its deployment type. Go to the directory that holds `ca.crt` and run this instead:

```bash
openssl x509 -in ca.crt -noout -fingerprint -sha256 | cut -d= -f2 | tr -d : | tr A-F a-f
```

**Step 3: Run the command for your deployment.** With Helm, the CA certificate sits base64-encoded under the `ca.crt` key of the Kubernetes secret `mcp-tunnel`, in the namespace of the same name. The command extracts it, decodes it and fingerprints it:

```bash
kubectl -n mcp-tunnel get secret mcp-tunnel -o jsonpath='{.data.ca\.crt}' | base64 -d |
  openssl x509 -noout -fingerprint -sha256 | cut -d= -f2 | tr -d : | tr A-F a-f
```

If your install has another install name, put that name wherever `mcp-tunnel` appears.

With Docker Compose, the certificate is the file `data/ca.crt`. Change to the deployment directory first, and if you added hosts, work on the first host:

```bash
sudo cat data/ca.crt | openssl x509 -noout -fingerprint -sha256 | cut -d= -f2 | tr -d : | tr A-F a-f
```